In the grades 9–12 English language arts arc of Anthropic's `k12-lesson-plan-creation` skill, Close Reading means annotating for a specific analytical lens, with multiple reads for different purposes if the passage is short. Academic Discussion is student-to-student: the teacher probes and does not direct, and a Socratic Seminar references specific passages by line. Craft & Language covers one precision craft move, whose effect and intent students analyze. The Writing Task is a sustained analytical or argumentative response made of arguable claim + textual evidence + analysis, with a counterclaim in argument.